**Q: My Claude API app costs more than I'd like and feels slow to users. Can Claude Code help with either problem?**

It has a workflow for each, both in the bundled `/claude-api` skill.

For spend, type `/claude-api cost-optimize` at the Claude Code prompt (v2.1.247 or later). It profiles where your project's Claude API spend goes, then proposes savings one change at a time. The options that it draws on include prompt caching, trimming unneeded input and output tokens, batch processing, effort and model choice.

For speed, type `/claude-api latency-optimize` (v2.1.319 or later). It finds where the time goes in your existing Claude API code and proposes changes that reduce how long people wait.